A developer investigating unexpected prompt cache misses can get an explanation from any Claude model, provided the calls go to the Messages API on either the Claude API or Claude Models on Google Cloud (Anthropic managed). Sending `diagnostics` to `/v1/messages` turns the comparison on. Work that runs in Managed Agents cannot use it, since cache diagnostics is unavailable there.